A loading spinner in a craft brewery's batch planning app never stops. The app, built on `claude-mythos-5-2`, waits for a line of commentary before it draws each tool call, and sometimes no line comes.

That commentary is a progress update, a beta feature in which Claude writes a note in a `thinking` block ahead of a tool call. Three rules shape how a client renders it. A tool call has at most 1 update in front of it. Claude can skip any update. An update block can also be empty with any thinking `display` value, including `"updates"`, which requires the `thinking-display-updates-2026-08-18` beta.

The app should treat the note as optional. It draws the `tool_use` block whether or not an update came first, prints the update when it has text, and shows nothing for an empty one.